Hikers reach a trailhead information screen in bursts, sometimes a minute apart and sometimes after a half-hour lull. The screen's backend preloads its long instructions at dawn, yet anyone arriving after a quiet spell waits as if nothing had been loaded.

The preload is a cache pre-warm, a Claude Messages API request with `max_tokens: 0` that writes a prompt prefix to the prompt cache. A pre-warmed entry has a time-to-live (TTL) and expires like any other entry. With the default 5-minute cache, the backend keeps it warm by sending a new pre-warm request at least every 5 minutes. For longer gaps between user requests, such as the half-hour lulls here, the 1-hour cache duration (`"ttl": "1h"`) is the option to use instead. A pre-warm incurs a cache write charge whenever the prefix is not already cached.